A data engineer builds a timeline of each Claude task by sorting log entries on their counter. Timelines for tasks that sat idle overnight come out scrambled, with repeated numbers.

In Cowork's OpenTelemetry events (Team and Enterprise plans), `event.sequence` is a counter meant for ordering events that share an `event.timestamp`. A session can stop running between prompts, for example when a task sits idle or Claude Desktop restarts. On resuming, it keeps its `session.id`, but `event.sequence` starts over. A later event can therefore carry a lower value than an earlier one, or repeat one.

She should sort by timestamp and use the counter only to break ties. With one session's events loaded as Python dictionaries keyed by attribute name:

```python
events.sort(key=lambda e: (e["event.timestamp"], e["event.sequence"]))
```